Allowed email domains on the Claude Team plan determine who can be invited to the account. Each organization has a set of these domains, and every team member needs an email address on one of them in order to receive an invitation. The rule applies to all members, with the domain of the invitee's address checked against what the organization allows.